**"What is set" versus "who set it" in Slack**

Two requests can sound alike. A manager asks for a report of how Claude is configured in all Slack channels, and later asks who altered one of those settings. The report, like tracking down access to a sensitive system or explaining odd behavior in a single channel, calls for auditing settings with the Claude Tag API, a beta limited to Claude Enterprise organizations. The question about who made the change is answered by Claude Tag Activity Feed events.